A game studio generates lines for background characters with Claude Haiku 5.5 and keeps reasoning switched off. One day someone raises the quality setting to `max`, and the requests return 400 errors. The cause is the pairing of two Messages API settings: `thinking` and effort, which sets how much work goes into the whole response.

Claude Haiku 5.5 and Claude Opus 5 accept `thinking.type` `"disabled"` only at `low`, `medium` or `high` effort. At `xhigh` or `max` the request fails with a 400 error. This combination works:

```json
{"thinking": {"type": "disabled"}, "output_config": {"effort": "high"}}
```

To keep `max`, the studio can leave `thinking` out. Both models then think adaptively by default, meaning Claude determines whether and how much to think. A fixed token budget is no alternative, because both return a 400 error for `"enabled"`.